The Qualia Connect plugin, listed in the Claude marketplace, connects an assistant to the user's account on Qualia Connect, where parties to a real estate closing work with their title company. According to the listing, the connection lets the user see which orders need attention. It also lets the user check the status of an order, along with that order's tasks and messages.